**Running the Activity Feed cURL example with an admin key: what do I export?**

*All I have is an `sk-ant-admin01-` key from the Claude Console. Should I stuff it into the compliance variable?*

Give it its own variable. The Compliance API guide's cURL examples read the key from `$ANTHROPIC_COMPLIANCE_ACCESS_KEY`, which is meant for a Compliance Access Key. A Console Admin API key goes in `ANTHROPIC_ADMIN_KEY`:

```bash
export ANTHROPIC_COMPLIANCE_ACCESS_KEY=sk-ant-api01-...
export ANTHROPIC_ADMIN_KEY=sk-ant-admin01-...
```

The distinct name keeps the admin key from overwriting a Compliance Access Key if you provision both. When you call the Activity Feed with the admin key, substitute `$ANTHROPIC_ADMIN_KEY` for `$ANTHROPIC_COMPLIANCE_ACCESS_KEY` in the example command.